**Q: Is it true that the Code Modernization plugin waits for approval before building anything, and that it won't apply its own security fixes?**

Both are true. In the Code Modernization plugin for Claude Code, the planning command is:

```
modernize-brief <name> [target-stack]
```

It produces the phased plan, called the brief, for a steering committee to approve. Nothing is built until you approve it.

Security is handled by `modernize-harden <name>`, which runs a security scan of the legacy system. Its output includes a reviewed patch, and you apply that patch yourself. Approving the brief and applying the patch are two of the six decisions that the plugin leaves to a person.